The connector test page on claude.ai is where developers try sign-up from your connector, a feature of the signing in with Claude beta. Each click of **Connect** or **Test again** on that page displays the **Continue with Claude** dialog box. Running a test there doesn't start a review. Use the page first, because once Anthropic turns the dialog box on for your listing, you can't restrict it to testers.